**Is the primary stream enough to supervise a workflow run?**

For most monitoring of a Claude Managed Agents workflow run (beta), `/v1/sessions/{session_id}/events/stream` supplies what a client needs. It shows each run thread being created, tagged with the run's `workflow_run_id`, and shows its running, idle and terminated status changes. Run-level news comes as `workflow_run.*` events. If a run thread makes a tool call that waits on your client, the server cross-posts it to this stream. The prompt given to a run thread is absent: reading that `agent.thread_message_received` event requires the thread's own stream or event list.